**Q: Am I right that the named errors in the Claude API's beta Organization API all share one HTTP status, so I need something else to tell them apart?**

That's right. The beta Organization API reference documents seven error codes, and every one returns HTTP status 400:

- `approval_required`
- `human_review_not_available`
- `invalid_tag_value`
- `legal_attestation_required`
- `organization_not_eligible`
- `report_page_too_large`
- `too_many_report_groups`

What distinguishes them is the `error_code`. Each error has a `details` object that carries this value, and each code has its own details type. An `invalid_tag_value` error, for example, has details of type `BetaInvalidTagValueErrorDetails`, whose `error_code` is `"invalid_tag_value"`.